**Why bother with a structured close at all? Once a case is over, can't I just file it away?**

The matter-close skill in Anthropic's litigation-legal plugin (claude-for-legal repository) takes the opposite view. It calls the outcome "the single most valuable data point the portfolio generates", and its reason is that outcomes calibrate the risk framework applied to future matters. Filing a case away would keep it but leave that information hard to use. The skill therefore captures the outcome in a structured form, with resolution type, date, final cost and lessons, so that, in its words, "the record is useful, not just archived."